The error handler in a film-subtitling service looks for a `retry-after` header on a `503` and, on finding one, schedules another attempt to renew the studio's Claude credentials. A reviewer asks whether the header alone proves that waiting is safe.

It doesn't. For a Linked billing token refresh at `auth.claude.com` (Claude Platform OAuth, a beta), a `503` counts as a refusal only with two marks: the `retry-after` header and `"type": "error"` at the top level of the body. With both, nothing was revoked, and the service waits at least as long as `retry-after` says before sending the refresh token again. If either mark is missing, the response is treated as any other `5xx`: the refresh might have worked and replaced the token. That case calls for one more send right away instead of a delayed one.